"Which Claude model should we use?" asks the lead engineer at a car insurance company. Her team is building a tool that reads policyholder messages and sends each one to the right desk, and three people have given her three different answers.

On Claude Platform, the choice of model for support ticket routing rests on trade-offs among three things: cost, accuracy, and response time. The team should decide how much each one matters for its own queue before picking.

If cost and speed weigh most and the sorting is simple, Claude Haiku 5.5 (`claude-haiku-5-5`) suits the job as the fastest and most cost-effective current model. If correct labels depend on deep subject matter expertise, a large number of intent categories, or complex reasoning, the team may opt for the larger Claude Sonnet model.